**When the unattended time limit starts counting on a Claude Desktop SSH host**

The unattended time limit stops a remote server and its Claude Code engines after a period with no connection from Claude Desktop; Linux hosts can set one shorter than 30 days, for Claude Desktop 6.6395.0 or later. Its count begins when the host notices that no Claude Desktop is connected to the remote server, which is not always the moment the device drops off. Following a closed lid or a lost network, noticing takes about 5 to 16 minutes with the SSH server's default settings.